Storage destination is the name a bucket gets once you connect it under **Storage destinations** on the Data retention page of the Claude Console. For Enterprise Frontier Safeguards (EFS, in beta), you then choose it for a workspace. Selecting it under **Sealed Safety Data storage** makes it the Safety data bucket for encrypted prompts, responses, and reasoning. Selecting it under **Safety Case and Transcript storage** makes it the Case bucket for readable material.